**Q: I assumed the Java SDK for MCP was Tier 1 like Python and C#. Is that right?**

It isn't. In the 2026-07-28 Model Context Protocol (MCP) documentation, the official Java SDK is Tier 2, and no other SDK shares that tier. Python and C# are Tier 1, while PHP and Kotlin are Tier 3. The tiers classify official SDKs by feature completeness, protocol support, and maintenance commitment. The Java SDK still supports what all official MCP SDKs support: creating servers, building clients, local and remote transports, and protocol compliance with type safety. Its documentation is at java.sdk.modelcontextprotocol.io, and its GitHub repository is modelcontextprotocol/java-sdk.